A warehouse inventory assistant was tested against a particular set of tools, and the team wants its requests to use precisely that set whatever the server offers later. The MCP connector (beta), which links the Messages API to remote Model Context Protocol servers, supports manual pinning under the `mcp-client-2026-09-15` or `mcp-client-2026-11-21` beta header. Take the `tools` array from an `mcp_tool_listing` block, the response block recording what a server returned, and paste it into that server's `mcp_toolset`:

```json
{
  "type": "mcp_toolset",
  "mcp_server_name": "example-mcp",
  "tools": [
    {
      "name": "echo",
      "description": "Returns the text it receives.",
      "input_schema": {
        "type": "object",
        "properties": { "text": { "type": "string" } },
        "required": ["text"]
      }
    }
  ]
}
```

The API stops asking that server for its tools, so no listing block appears for it. The toolset consists of exactly these entries, with `default_config` (set-wide settings) and `configs` (per-tool overrides) still applied.